**Q: I'm new to Anthropic's financial-services repo. To test a change to the claude-for-msft-365-install plugin, I assume I build it and start a dev server first?**

No. The claude-for-msft-365-install plugin, in the anthropics/financial-services GitHub repository, is admin command-line tooling rather than an app, so there is nothing to build and no server to boot. Its surface is the terminal: `scripts/*.sh` on macOS and `scripts/*.ps1` on Windows.

The plugin includes a skill named `verify` for testing. That skill checks changes to the admin scripts and commands by driving them against an isolated fake `$HOME`, meaning a scratch directory that stands in for the user's real home folder while the scripts run.